**A shared helper that reads from the wrong folder**

Leila's Claude Code add-on offers helper methods to other add-ons. When a colleague's add-on calls one, a relative path points somewhere she didn't expect, and her attempt to submit a prompt fails.

This follows from how Claude Code mods (plugins with hooks) treat added namespaces. Leila added hers in `engine.create`. When another mod's hook calls a method on it, the `$` calls her method makes to the mods API run in that hook's context until every hook on that event returns. During that time, a relative path resolves against that hook's working directory, and `$.prompt.submit` rejects while the turn is waiting on that hook.

Once every hook on the event has returned, her method's later calls run in her own mod's context. Work that depends on her mod's context, or that submits a prompt, belongs after that point.